**Q: Why would anyone pin an MCP tool list on Claude Opus 5.6? Picking up server changes seems like the whole point.**

An unpinned list exposes running conversations to a failure that your own code didn't cause. When a thinking block is sent back to Claude Opus 5.6, the API runs a prefix check to confirm that the `system` prompt, `tools`, and messages before it haven't changed. If you use the MCP connector without a pinned list, a change to a server's tools can fail that check, and by default the request returns a "bound to a different conversation" 400 error.

Pinned MCP tool lists are a beta feature. Test this on Claude Opus 5.6 itself, since a prefix check test run on Claude Opus 5.5 doesn't cover MCP tool lists.